**Proving a pod's identity to Entra with the projected token**

An AKS (Azure Kubernetes Service) pod headed for the Claude API first needs a Microsoft Entra token, and its proof of identity is the content of the file at `AZURE_FEDERATED_TOKEN_FILE`. The form it submits contains:

- `client_assertion`: the file's contents
- `client_assertion_type`: `urn:ietf:params:oauth:client-assertion-type:jwt-bearer`
- `client_id`: the value of `AZURE_CLIENT_ID`
- `grant_type`: `client_credentials`
- `scope`: `api://<APP_ID>/.default`, built from the audience app registration's client ID

Read `access_token` from the response to get the Entra token. The form is POSTed to `https://login.microsoftonline.com/<AZURE_TENANT_ID>/oauth2/v2.0/token`.